Claude Haiku 5.5 keeps thinking blocks from previous assistant turns by default on the Claude API, and those blocks count toward the context window like other input tokens. This differs from all Haiku models through Claude Haiku 4.5, for which the API automatically strips previous thinking blocks from the conversation history when they are passed back. Thinking block clearing can override either default.